**Which browsers offer backgrounds and tab audio sharing**

Chrome and Edge are the only browsers that can do both of two things: show a virtual background and share a tab's audio. Tab audio sharing on them also depends on SharedArrayBuffer, which needs COOP/COEP headers. Firefox gets virtual backgrounds without tab audio, while Safari, iOS/iPadOS and Android get neither. That breakdown describes the Zoom Meeting SDK for Web and appears in the browser support reference bundled with the partner-built Zoom plugin for Claude.